It is late afternoon, and Aiko, an account executive for an industrial printer maker, has finished a long call with a prospect. What she holds is a rambling transcript and a page of scribbled notes. She needs a tidy record, a list of what to do next, and a message to send the prospect.

The Sales plugin in the Claude marketplace has a command for this task:

```
/call-summary
```

It processes call notes or transcripts into a structured summary that includes action items and draft follow-ups. Aiko can give it either her notes or the transcript, since the command accepts both kinds of material. Pasting notes is enough, because every command in the plugin works standalone with web search and the user's input. Connecting a call transcription platform is an option for richer context.